A radio station is staffing two projects, a show-notes writer and a call-in screener, and the same five people touch both in different ways. The producer wants one person to build on the first project and merely experiment on the second.

Claude Platform allows this because a member can hold a different role in each workspace. There are five workspace roles:

- **Workspace User:** playground only
- **Workspace Limited Developer:** create and manage API keys and use the API, with some limits in the Claude Console
- **Workspace Developer:** create and manage API keys and use the API
- **Workspace Admin:** manage workspace settings and members
- **Workspace Billing:** view billing information, inherited from the organization billing role

That person becomes Workspace Developer in the show-notes workspace and Workspace User in the screener workspace. Workspace Billing is the one role that cannot be assigned by hand.